A junior purchasing clerk types "go with the first finisher" and is surprised to be asked for a name before the choice is written down. She had assumed the assistant could skip that detail.

The question comes from the supplier-bid contract in Anthropic's claude-for-manufacturing plugin. When a buyer states a decision, the `supplier-quote-request` skill writes a selection record, and its `decided_by` field is a required string. It holds the name the buyer gave, exactly as given, and the skill asks for the name rather than leaving the field blank.

The name is used downstream. When the `quote-build` skill prices an outside-processing line from an awarded bid, it cites `decided_by` together with the supplier, `bid_ref`, `received_at` and `decided_at`. The clerk supplies the name, and it is recorded in the form shown by the contract's made-up example:

```yaml
decided_by: "Dana Whitfield"
```